**Q: How do I get permission to put tags on Zoom Rooms and take them off again? I sometimes tag one room and sometimes every room at a location.**

Both ways of tagging share one granular OAuth scope, and removal has another. According to the Zoom plugin's scopes reference in Anthropic's knowledge-work-plugins repository, "Assign Tags to a Zoom Room" and "Assign Tags to Zoom Rooms By Location ID" each use `zoom_rooms:update:room_tag:admin`. "Un-assign Tags from a Zoom Room" uses `zoom_rooms:delete:room_tag:admin`.

The resource name in these scopes is `room_tag`. It differs from `tag`, which appears in the scopes for creating, editing and deleting a tag itself, such as `zoom_rooms:delete:tag:admin` for "Delete Tag".